**Q: Okay, so I've finally got an `IClosedCaptionController` in my Zoom Windows Meeting SDK project. What can I actually call on this thing?**

Six methods appear for `IClosedCaptionController` in the architecture outline of the Windows captions guide that ships with the Zoom plugin, a partner-built Claude plugin in Anthropic's knowledge-work-plugins repository:

- `SetEvent(IClosedCaptionControllerEvent*)`
- `EnableCaptions(bool)`
- `StartLiveTranscription()`
- `SetMeetingSpokenLanguage(int)`
- `SetTranslationLanguage(int)`
- `SendClosedCaption(const zchar_t*)`

`SetEvent` takes a pointer to an `IClosedCaptionControllerEvent`, the interface that a caption event listener class derives from. `EnableCaptions` takes a boolean, and `StartLiveTranscription` is listed with no arguments. The two language setters, one for the meeting's spoken language and one for the translation language, each take an `int`. `SendClosedCaption` accepts a `const zchar_t*`. Together the methods belong to the controller that serves both manual closed captions and live transcription.